A developer slims down the Linux image for a data-cleaning agent and installs Bash under a custom directory. Typing `bash` works in her terminal, yet the agent's shell commands fail on that image.

The cause is a host requirement of self-hosted Claude Managed Agents (beta). Every worker, meaning the process that runs sessions on your machine, needs a Linux or macOS host with `/bin/bash` at that exact path. This holds for the `ant` CLI worker and the SDK workers alike. The worker's `bash` tool runs `/bin/bash` directly and does not consult `PATH`, so her custom location is never looked up. The fix is to make Bash available at `/bin/bash` in the image.

The same rule matters on macOS, where that path is the system Bash 3.2. A newer Bash placed earlier on `PATH` is not the one that the tool runs.